**`agent_ids[]`, `deployment_ids[]` and `environment_ids[]`**

`agent_ids[]`, `deployment_ids[]` and `environment_ids[]` are the Claude Managed Agents filters on `GET /v1/organizations/analytics/usage`, a beta Claude API endpoint. `agent_ids[]` keeps usage incurred by sessions of specific agents. `deployment_ids[]` keeps usage from sessions that specific deployments started. `environment_ids[]` keeps usage from sessions that ran in specific environments. Each has a matching breakout dimension:

```
group_by[]=agent_id
group_by[]=deployment_id
group_by[]=environment_id
```